A freelance grant writer, Hannah, has months of call notes from different nonprofit clients mixed together. She would like to sort them by client and wonders whether she can do that from Claude or only read what is there.

Her notes are in Granola, an AI notepad for meetings. The Granola plugin in the Claude Marketplace lists five folder tools:

- `list_meeting_folders`
- `create_folder`
- `update_folder`
- `add_note_to_folder`
- `remove_note_from_folder`

Going by their names, the set covers more than browsing: one lists folders, two create or update them, and two put notes into folders or take them out. For Hannah's cleanup, `create_folder` matches making a folder per client, `add_note_to_folder` matches filing each call, and `remove_note_from_folder` matches undoing a misfiled one. Claude only sees notes that she can already access in Granola.